Exporter, provider, deferred shutdown, two registrations, client: this sequence makes the Anthropic Go SDK's OpenTelemetry spans print on the console. The exporter outputs spans, the tracer provider creates them, and the propagator lets the SDK send the `traceparent` header. In code, the sequence begins at `stdouttrace.New` and ends at `anthropic.NewClient()`.

```go
exporter, err := stdouttrace.New(stdouttrace.WithPrettyPrint()) // exporter
if err != nil {
    panic(err)
}
provider := sdktrace.NewTracerProvider(sdktrace.WithSyncer(exporter)) // provider
defer provider.Shutdown(ctx)                                          // shutdown
otel.SetTracerProvider(provider)                                      // registration 1
otel.SetTextMapPropagator(propagation.TraceContext{})                 // registration 2
client := anthropic.NewClient()                                       // client
```